Long family-history sessions are the norm for a genealogy assistant built on the Claude API with Claude Haiku 4.5 and thinking turned on. Its developer wants to predict how much of the message history prompt caching can still reuse when a user types a new question.

The deciding factor is where the first thinking block sits. A thinking block holds Claude's reasoning and is sent back with the history. Claude Haiku 4.5 keeps only the thinking of the turn in progress, so a user message that isn't a tool result removes all earlier blocks. The messages cache then misses starting at the earliest one.

To make the prediction, the developer scans the outgoing messages from the top and finds that first block. Everything from there on misses. The cached tools and system prompt are kept when a block is dropped.